An invoicing assistant has five tools, and one talks to a payments service that is slow to come up. The code assembles the tool list on each request from whatever currently responds, so the list shifts between turns and the model's earlier reasoning gets dropped.

On Claude API models with preserved thinking, such as Opus 5.5 and later, the `signature` on each `thinking` block records the set of `tools` along with the system prompt and prior messages. A rebuilt list is an edit to that record.

With a small fixed set, build the whole `tools` array before the first request. Set `defer_loading: true` on tools that may not be ready, here the payments tool, and leave at least one tool non-deferred, since deferring all can get a 400. Store the array exactly as sent, and replay that stored copy on every later request in the conversation.